In-app surveys, the Claude Enterprise feature that captures members' feedback, are treated as the customer's data, so Anthropic accesses them only as necessary to operate the service. In its article of October 28, 2026, Anthropic said that surveys could now be enabled for organizations that use customer-managed encryption keys. For organizations that set one retention period for all data, surveys and their responses are deleted on that schedule.